**An identity that is not a person**

Some identities in a Claude API organization do not stand for a human being. An entry named `ci-deploy-bot`, with the ID `svac_01SDCCSbTxrXDpWc1phhtcfK`, is an example of one: it has a name, it is non-human, and it exists inside the caller's organization. The Claude API calls this kind of identity a service account, and the beta Get Service Account endpoint returns it as a `BetaServiceAccount` object.